**Giving Claude the same briefing at the start of every session**

Each morning a technical writer opens Claude Code and pastes the same note saying that the docs site builds from the `handbook` folder. She would like Claude to have that note without the pasting.

A hook, a shell command that Claude Code runs at a lifecycle event, can supply it. For four events, `UserPromptSubmit`, `UserPromptExpansion`, `SessionStart` and `PostModelSwitch`, a hook that exits 0 has its stdout added to Claude's context, provided Claude Code treats that output as plain text. `SessionStart` fires when a session begins or resumes, so it suits her. In `~/.claude/settings.json` she adds:

```json
{
  "hooks": {
    "SessionStart": [
      {
        "matcher": "",
        "hooks": [
          { "type": "command", "command": "echo 'The docs site builds from the handbook folder.'" }
        ]
      }
    ]
  }
}
```

To repeat the note whenever a prompt is submitted, she would use `UserPromptSubmit` instead.